The neighborhood newsletter generator was supposed to save Claude's draft to a file, but the line `f.write(response.content)` fails because the value is not a string. Its developer had assumed the reply came back as plain prose.

In the Anthropic Python SDK, the `content` of a response from `client.messages.create` is a list of content block objects. The list can include a `TextBlock`, a `ThinkingBlock`, a `ToolUseBlock` and other kinds. Each block has a `.type`, and code should check it before touching `.text`. The fix writes out only the text blocks:

```python
with open("draft.txt", "w") as f:
    for block in response.content:
        if block.type == "text":
            f.write(block.text)
```

Blocks of any other type, such as thinking or tool use, are skipped by the condition and stay out of the newsletter file.